A museum's audio-guide team issues Windows machines, and the new admin of its Claude Console organization is planning her setup. She wants to sign in from a terminal and then run a script that manages workspaces. Her habit is to launch scripts from PowerShell.

On Windows, the `ant` CLI, Claude Platform's command-line tool, can be installed inside Windows Subsystem for Linux (WSL). She opens a WSL shell and runs the curl installer that also serves macOS and Linux:

```bash
curl -fsSL https://platform.claude.com/install/ant.sh | sh
```

Where she signs in decides where the script should run. After a sign-in with the CLI inside WSL, her code has to run inside WSL too so that it finds that sign-in. She therefore moves the script's launch from PowerShell to WSL. Signing in with the `org:admin` scope, which manages the whole organization, also requires the admin role and the latest CLI version.